The `auto` permission policy in Claude Managed Agents allows a tool call to pause until the developer's application approves or rejects it. The answer comes from the loop that reads the session's event stream. In the PHP SDK, that loop spots a paused call by checking `agent.tool_use` and `agent.mcp_tool_use` events for an `evaluatedPermission` of `ask`.

```php
foreach ($stream as $event) {
    if (in_array($event->type, ['agent.tool_use', 'agent.mcp_tool_use'], true) && $event->evaluatedPermission === 'ask') {
        // paused: send the decision with $client->beta->sessions->events->send(...)
    }
}
```